An Owner may complete Claude Tag setup, open **Data and privacy** and the **Claude Tag** page in **Organization settings**, and find no row for deleting inactive Slack sessions on either. If both **Retention period for Claude Tag sessions** and **Retention policy** are missing at that point, it means the organization lacks access to Claude Tag's session retention setting, an Enterprise plan feature.